A ferry operator's text-message bot forwards Claude's timetable answers to passengers. Its developer wants one plain string from each reply and code that keeps running when a reply has nothing to forward.

A response from the Claude Messages API carries its output in `response.content`, a list of blocks that each have a `type`. The written answer is in blocks whose type is `"text"`. This Python expression, applied to the result of `client.messages.create(...)` in Anthropic's SDK, picks it out:

```python
text = next((b.text for b in response.content if b.type == "text"), "")
```

The generator skips blocks of any other type, and `next` takes the first text block's `text`. The second argument is the default, so a response with no text block yields `""` instead of an exception, and the bot can check for the empty string before sending. Only the first text block is returned; reading all of them takes a loop over `response.content`.